A real estate agent is about to use Claude Desktop while a colleague watches her screen. Her personal bank accounts are linked, and she would prefer that Claude not pull balances into its replies during the session.

She can turn Plaid off for chats. Plaid is the network through which Personal Finance, Claude's beta feature on Pro, Max, and Ultra plans in the US, connects to banks, and Claude reads linked accounts in chats without asking each time unless she changes this. On the web and Claude Desktop the steps are the same:

1. Click "+" in the message box.
2. Click "Connectors."
3. Switch Plaid off.

When she wants to ask about her money in a chat again, she follows the same path and switches Plaid on.